Account suspension or termination is a possible consequence under Anthropic's Guidelines for Organizations Serving Minors, which apply when minors interact directly with products incorporating Anthropic's API(s). Either of two situations may lead to it: the organization fails to implement the safety recommendations when Anthropic requests them, or the organization has a continued high violation rate.